**Fetching a batch with AWS credentials**

Someone who authenticates with an AWS access key, secret key and session token can look up a Message Batch with a SigV4-signed request:

```bash
curl https://aws-external-anthropic.$AWS_REGION.api.aws/v1/messages/batches/$MESSAGE_BATCH_ID \
    -H 'anthropic-version: 2026-10-21' \
    --aws-sigv4 "aws:amz:$AWS_REGION:aws-external-anthropic" \
    --user "$AWS_ACCESS_KEY_ID:$AWS_SECRET_ACCESS_KEY" \
    -H "x-amz-security-token: $AWS_SESSION_TOKEN" \
    -H "anthropic-workspace-id: $ANTHROPIC_AWS_WORKSPACE_ID"
```

The region appears twice, in the hostname and in the signing string. `x-amz-security-token` carries the session token, while `anthropic-workspace-id` carries the workspace. This is the form that the beta-reference endpoint Retrieve a Message Batch takes on Claude Platform on AWS.